Physicist Anneliese asked Claude Science in Claude to simulate particles diffusing through a membrane and animate the result. She is on her laptop, in a chat she started herself. When she selects the result, it opens as text, with no play button or time slider.

For an animation that opens as text in one's own chat, the fix is to reload the page. Anneliese refreshes the page, then selects the animation in Claude's answer again.

If it still shows as text, other causes have their own remedies. A phone or tablet shows only a picture or text, so a computer is needed. A file over 10 MB calls for asking Claude for a smaller one. On Team or Enterprise plans, an Owner should confirm that **Artifacts** is on in **Organization settings > Artifacts**.